Running code from a stranger's pull request makes Diego uneasy. He maintains an open-source command-line tool, and an agent that reviews contributions would have to execute that code on a machine holding his Claude API key.

The Claude Cookbooks recipe `pr_review_crew`, "Unblocking code review with the Claude Agent SDK", handles this with a jail. A shell prefix runs every command in a bubblewrap jail that has no network and no API key. A command started during the review therefore has no network to use and no API key to pick up.

The same jail serves the recipe's own test runs, the ones in which its code executes each proving test twice on both versions of the code. Agent commands and those test runs share one set of restrictions. The recipe pairs the jail with a `PreToolUse` hook and with auto mode, which reviews the riskier calls.